**Q: Our app mixes `claude-haiku-4-5-20251001` for quick tasks with `claude-opus-5-6` for hard ones. I heard that having customers pay through their own Claude organization is only for the newest models. True?**

That's mistaken. The feature is called Linked billing, and on the Claude API it's available through the Messages API for all models. Both of the models that you use are supported.

Its status is the same everywhere: Linked billing is in beta on every model. Requests that send the `billing_policy` field need the `user-profiles-billing-2026-10-01` beta header. Linked billing is part of Claude Platform OAuth, which is a Beta Service. Endpoints, parameters, and behavior can change during the beta, and it might not be suitable for production use.